**Q: A colleague left and I've been handed their headcount model. Four tabs, formulas pointing everywhere, and I'm scared to touch it. What should I ask Claude first?**

Before you change anything, open Claude for Excel, the sidebar available on all paid plans, and ask it to orient you. The short version is "Walk me through this workbook." A fuller prompt is:

```
Walk me through this workbook—what's on each tab and how do they connect?
```

Claude then maps the data flow: which cells feed into which sheets, where the assumptions live and how totals roll up. In Claude Academy's HR headcount planning tutorial, the workbook had Assumptions, Headcount, Compensation and Summary tabs, and Claude returned a visual diagram showing how data flows from Assumptions through to Summary.